Overnight, a bioinformatics researcher leaves Claude Code refactoring her analysis pipeline. Some mornings she finds that the work ended early because a request to the API failed, and she wants her own script to react at the moment that happens.

Hooks are how Claude Code runs something in response to an event, and version 2.1.78 added the event she needs. The `StopFailure` hook event fires when the turn ends due to an API error. A rate limit and an authentication failure are two examples of such errors, and the event covers others as well. By attaching her script to `StopFailure`, she gets it run when an API error is what ended the turn.